**Effort or budget: which knob controls thinking depth on Claude Opus 4.5?**

*We send both an effort setting and `budget_tokens` to `claude-opus-4-5-20251101`. I want deeper reasoning on hard tickets. Which do I adjust?*

Adjust `budget_tokens`. Under extended thinking on the Claude API, the fixed budget is what determines how deep the thinking goes. That is why the fix, when a change in effort leaves the thinking unchanged, is to change the budget.

Effort still matters on Claude Opus 4.5: it shapes the whole response, and it works together with the budget.

One caution before varying the budget per ticket: the `budget_tokens` value is part of the cached prompt, so changing it within a conversation makes cached messages miss.